`event.id`, the top-level id on a Claude Managed Agents webhook delivery, serves as the idempotency key, because Anthropic retries failed deliveries with the same value. A handler should dedupe on it but mark an id handled only once handling has finished. If handling threw, the retry has to be processed or the reply is lost. In the Linear bridge quickstart, a duplicate that arrives while the first attempt is still running gets a 503, not a 204: acking it would mark the event delivered while the outcome is still unknown.